**Some errands shouldn't be delegated**

Victor helps his elderly father with paperwork. After Claude compared grocery delivery prices for him, he thought of also having it pay bills from his father's bank account and book visits through a patient portal. He guesses that running Claude in his own Chrome, already signed in, might suit this better than the side panel.

Neither option fits. Anthropic strongly advises against using the built-in browser in Claude Desktop, or the Claude in Chrome extension, to manage or act on sensitive information. Financial accounts, medical information, and other people's personal data all fall under that advice, and Victor's plan involves all three.

He should handle the payments, banking, and medical accounts himself in his own browser. Jobs such as comparing delivery times across several sites remain the kind of web work to hand off to Claude.